A help desk technician gets two tickets: one user can choose only **Always ask** or **Blocked** for web search, and another finds no setting for it at all. In Claude Desktop on third-party (3P), the administrator's configuration sets the minimum for each user's web tool settings.

With `WebSearch` or `WebFetch` set to `"ask"` in `builtinToolPolicy`, the user selects **Always ask** or **Blocked**, next to the line **Restricted by your admin**. With the tool listed in `disabledBuiltinTools`, it has no row and there is nothing to set.

Two exceptions apply. The **Web fetch** row stays while Web Fetch is routed through the organization's own MCP server. When a tool is removed from only one part of the app, the Claude tab or Code sessions, the **Plugins** page keeps the row, and the **+** menu omits it in that part.